A nonprofit's grant writers each worked with Claude alone, pasting the same background documents into separate chats and losing track of which version of a proposal was current. Their director wanted one place where the group could work together and where Claude could draw on the organization's own material. Anthropic describes the Claude Team plan as providing this: a shared workspace where everyone on the team can collaborate with Claude on projects and access internal knowledge through connectors. For the grant writers, a proposal could be one project that the whole group works on in the shared workspace, and connectors would give access to the nonprofit's internal knowledge. Anthropic described these features in its January 28, 2026 update on the Team plan, which also lowered seat prices.